# Recipe: reading groups and identity from nested token claims

**Problem.** An OpenID Connect provider puts a person's details inside an object, and a self-hosted Claude Managed Agents server looks for groups in a top-level `groups` claim and for the caller's identity in `sub` by default.

```json
{
  "iss": "https://id.example.com",
  "aud": "cma-api",
  "sub": "7f3a",
  "staff": { "number": "E1042", "teams": ["lab-7", "ops-core"] }
}
```

**Solution.** In the issuer's `auth.issuers` entry, start the claim name with `/`. The server then treats it as a JSON Pointer into nested claims.

```yaml
auth:
  issuers:
    - name: staff-idp
      issuer_url: https://id.example.com
      audiences: [cma-api]
      groups_claim: /staff/teams
      subject_claim: /staff/number
      stable_subject: true
      roles:
        - group: "lab-?"
          role: user
        - group: "ops-*"
          role: admin
      login_client_id: terminal-app
      login_scopes: [openid]
```

**Roles.** `?` stands for one character, so `lab-?` matches `lab-7` and not `lab-12`. `*` stands for any run of characters, and a group without wildcards matches exactly. This caller matches two pairs and gets the higher role, `admin`. The third available role is `developer`.

**Identity.** `/staff/number` is neither `sub` nor `oid`, so `stable_subject` applies. At its default of `false`, the agent tokens of the server's agent identity feature leave out the `actor_sub` and `actor_iss` claims. The `true` above is the operator's promise that the provider never changes a person's number and never reassigns it. The server performs no check, so confirm this with the provider first.

**Terminal login.** `login_client_id` is the client ID of the application that terminal login uses, and no second issuer entry can set it. `login_scopes` lists the requested scopes. The value shown repeats the default, and the field needs `login_client_id`.